Where in the AWS documentation is Amazon Bedrock pricing described? The answer is the address https://docs.aws.amazon.com/bedrock/latest/userguide/bedrock-pricing.html, whose path shows that it sits inside the Bedrock user guide. A developer running Claude through the `bedrock-runtime` endpoint who wants the pricing documentation written by AWS goes there, and the document at that location is called the Bedrock pricing guide.